Following a database restore, a concert-ticketing company's support agent stayed silent. The engineer had stopped the servers, restored the data and run the same Helm command as always, yet the cluster showed no server pods at all. Normally the server count rises and falls automatically with demand.

This is expected behavior for self-hosted Claude Managed Agents on Kubernetes. If autoscaled servers are stopped for an upgrade, a rollback or a restore, the server's usual `helm upgrade` command leaves them at zero replicas. Starting them takes two runs of that command in a row. The first run adds these options:

```bash
--set server.autoscaling.enabled=false --set server.replicas=2
```

Once the servers are ready, the second run omits them, which turns autoscaling back on and briefly reduces the servers to one.